**Offboarding does not clear a member's plugins**

An offboarding checklist for a Claude Enterprise organization needs its own step for plugins. Taking a member out of the organization leaves their plugins in place, and they can outlast even the deletion of the member's account, so neither event should be counted on to remove them. They remain in the Plugins API inventory under the former member's `user_id`, where an administrator can review them and remove them. The tool for locating them is the `owner_user_id` filter.